**A confirmation that mentions your own checkout**

Arjun, a platform engineer, duplicates his Claude Code conversation and reads a line ending with `edits this checkout`. He expected the duplicate to work somewhere else.

The line is the confirmation from `/fork`, which copies a conversation into a background session in agent view (research preview). That ending appears in two cases. In the first, the session was launched inside a worktree of a bare-repository layout. There is no main working tree to return to, so the copy stays where it is. In the second, worktree isolation is turned off in a session that isn't inside a linked worktree, and the copy then edits the files he has open.

Arjun keeps all his checkouts as worktrees of a bare repository and launched Claude Code inside one, so the first case applies.